**What does the Claude API send back if a HIPAA-enabled organization asks for a feature it isn't allowed to use? I'm writing our error handler.**

Handle a `400` status with the error type `invalid_request_error`. When the API refuses features that aren't eligible under HIPAA readiness, the message names them, as in this response for code execution:

```json
{
  "type": "error",
  "error": {
    "type": "invalid_request_error",
    "message": "The requested features are not available for HIPAA-configured organizations: code_execution."
  }
}
```

To recover, remove the named features from the request and send it again. If the workload needs those features and doesn't require HIPAA readiness, run it from a separate organization, because HIPAA readiness is enforced at the organization level. Treat the error as incomplete protection, since a request that succeeds doesn't prove that your Business Associate Agreement covers it.